**`code_challenge_method` values in Zoom OAuth**

`code_challenge_method` is the PKCE (Proof Key for Code Exchange) parameter that states how the app's secret, the `code_verifier`, is turned into the challenge. The Zoom plugin's PKCE guide, in Anthropic's knowledge-work-plugins repository, says Zoom supports two values. `S256` is a SHA256 hash of the verifier; it is recommended and listed as supported by all OAuth 2.0 servers. `plain` sends the verifier as-is with no hash; it is weaker and for legacy support only. The guide says to always use `S256` and avoid `plain`.

```javascript
authURL.searchParams.set('code_challenge_method', 'S256');
```